A remote MCP server is a Model Context Protocol (MCP) server that is hosted on the internet instead of on the user's own machine. In function it is similar to a local MCP server. It exposes three kinds of things: tools, prompts and resources. Claude can use these to perform tasks on the user's behalf. The difference between remote and local MCP servers lies in where the server runs.